**Linked accounts** is the area of Anthropic's Verification Portal where an end customer can see a Claude Platform user profile that has been linked to their Anthropic organization. A user profile is the record a platform uses to attribute requests to one end customer. The profile itself contains no field stating that it is linked, so a platform that retrieves it through the Claude API won't find a linked indicator there.